# How to keep track of background agents in Claude Code

Claude Code, Anthropic's agentic coding tool for the terminal, can run sessions in the background, started with `claude --bg` or from agent view (`claude agents`). Versions 2.1.144 and 2.1.145 added several ways to see what those sessions are doing.

**1. List live sessions from a script.** Version 2.1.145 added this command:

```bash
claude agents --json
```

It lists live Claude sessions as JSON. The changelog names tmux-resurrect, status bars and session pickers as uses.

**2. Watch the tab title.** Also as of 2.1.145, the terminal tab running `claude agents` shows how many agents are awaiting input, so a window you have alt-tabbed away from still tells you when an agent needs attention.

**3. Read the newer input fields.** The input for Stop and SubagentStop hooks gained two fields in 2.1.145: `background_tasks` and `session_crons`. The JSON passed to the status line now carries GitHub repo and PR information when that information is detected.

**4. Follow agents in traces.** If you collect OpenTelemetry (OTEL) data, look at the `claude_code.tool` spans, which received `agent_id` and `parent_agent_id` attributes in 2.1.145. That release also fixed trace parenting, so spans from a background subagent nest under the Agent tool span that dispatched it.

**5. Return to a session.** Run `/resume`. Since 2.1.144, its list includes sessions started via `claude --bg` or agent view alongside interactive ones, and the background entries are marked `bg`. A session resumed on 2.1.144 keeps the model it was using and does not pick up a `/model` choice made in another session.